"If they leak, we can go to court to stop it. If we leak, we owe a fixed sum. Is that normal?" A business development manager at a logistics firm asks this about a two-way confidentiality agreement.

Anthropic's legal plugin includes a skill called `triage-nda`, which has Claude screen the remedies in an NDA (non-disclosure agreement) against three checks. First, it treats injunctive relief language as standard: an acknowledgment that breach may cause irreparable harm and that equitable relief may be appropriate. Second, it says to avoid liquidated damages clauses, meaning damages set in advance, in NDAs. Third, in a mutual NDA the remedies provisions should apply equally to both parties.

By those checks, the court-relief language is ordinary, but the fixed payment and the lopsided treatment are problems. The skill assists with legal workflows without giving legal advice, and qualified legal professionals should review its results.